**Q: So Doppel's "self-healing" detection pushes its own fixes live with nobody looking, right?**

No. As of Anthropic's case study on Doppel, a person still reviewed, validated and deployed each fix. What the automation does is shrink the pile that a human has to look at. In Doppel's self-healing loop for email threat detection, Claude proposes detection changes, and most of those proposals never reach a person. A separate Claude validator, which checks that a change generalizes, and the evals that score it filter them out first. A human reviews only the best candidate from each run.